After listing a project's attachments with the Claude Compliance API, a client that wants the content itself chooses a route by attachment kind. When the attachment is a project document and its text is needed, the call is `GET /v1/compliance/apps/projects/documents/{claude_proj_doc_id}`. When it is a file and the raw bytes are needed, the call is `GET /v1/compliance/apps/chats/files/{claude_file_id}/content`. The file download route sits under `chats/files`, even though the file is attached to a project.